The architecture of "S2S OAuth with Redis Caching (Production Pattern)", the Server-to-Server OAuth example in the Zoom plugin for Claude, is a stack of four layers. First is an Express app. Beneath it sits the `tokenCheck` middleware, responsible for automatic token management. Third comes a Redis cache whose entries expire by TTL (time to live). The last layer is the set of protected Zoom API routes.